**What `workspace_id` can and cannot do in an `anthropic` provider block**

The Anthropic Terraform provider (`anthropics/anthropic`, in beta) has an optional `workspace_id` argument. On the Claude API it normally selects nothing: the credential determines the workspace, and the provider stops when the two disagree. Whether the argument belongs in a block therefore depends on the credential behind it.

Managed Agents resources, such as `anthropic_beta_agent` and `anthropic_beta_environment`, have to be managed by a credential that acts in a single workspace. A plain `ant auth login` meets that requirement, as do a Workload Identity Federation profile scoped `workspace:developer` and a workspace-scoped API key.

One credential is different. From provider 0.2.0, an API key with no workspace scope, provided it is not an Admin API key, acts in whichever workspace `workspace_id` names. With the argument set, such a key can manage Managed Agents resources:

```hcl
provider "anthropic" {
  organization_id = var.organization_id
  workspace_id    = var.workspace_id # the unscoped key acts here
}
```

Outside that case, a block whose credential is organization-level cannot set `workspace_id`. This rules out the argument for an `org:admin` login and for an Admin API key. The Admin API key is limited in reach as well: among the main organization types it manages `anthropic_workspace`, `anthropic_workspace_member` and `anthropic_external_key`, and it does not cover the service account or federation types.

The exception for unscoped keys does not make keys the preferred route. A federation profile comes first in pipelines, `ant auth login` comes first at a terminal, and an API key is for cases where neither works. The block above contains no key on purpose, because a saved plan would hold any key or token written into it.